An engineering manager at a game studio is told that her contractors' role covers "stable features only", and she would like to write down once exactly which features that means. The role's `organization` grant carries the action `capability_access_all_ga`, one of two blanket capability-access modes described in the Anthropic Terraform provider's documentation for the `anthropic_rbac_role_permissions` data source (public beta).

The other mode, `capability_access_all`, grants every product-feature entitlement except `inference_hooks_inspection`. The `capability_access_all_ga` mode grants the subset of those entitlements that are for stable features, as that subset stands at permission-check time. Because the subset is the one in force when the check happens, a list she records today reflects only today's state. Neither mode grants model-access entitlements, so this row tells her nothing about which models the contractors may use.